The error log of a chess-training app shows a 400 every time the backend touches its agent's saved notes, although starting agent runs works fine. Months earlier, someone wrapped the Anthropic SDK in a helper that appends the same opt-in flag to every call "to be safe".

That helper is a likely cause. The app uses Claude Managed Agents, a beta product, and the failing calls are the `client.beta.memory_stores.*` ones. On these calls the SDK already sets the Memory Stores beta header, `agent-memory-2026-07-22`. When the helper adds `managed-agents-2026-04-01` by hand, the request goes out with both headers, and a memory store request with both returns a 400.

The fix is to stop adding `managed-agents-2026-04-01` to memory store calls and let the SDK choose. Session calls lose nothing by this, because the SDK sets `managed-agents-2026-04-01` on `client.beta.sessions.*` automatically.